**Q: I keep dozens of virtual cards going. My understanding is that the Privacy.com plugin for Claude is pitched at making changes across lots of cards, with controls like caps and pausing. Is that accurate?**

That's accurate. The Privacy.com listing in the Claude marketplace describes the plugin as an "AI-powered virtual card agent" that helps you "make changes programmatically and at scale." The listing says this gives you deeper control over your payments, and it names three features as examples: spend limits, card pausing and card closing. The plugin's tool list has matching names: update_card_spend_limit for limits, pause_card and unpause_card for pausing, and close_card for closing.